`dmPolicy` and the top-level `allowFrom` govern direct messages in the `access.json` file of the Telegram plugin for Claude Code. `allowFrom` is an array of the numeric Telegram user IDs that are allowed to DM the bot, each written as a string. `dmPolicy` sets the handling for DMs from senders who are not in that array; its values are `pairing`, `allowlist` and `disabled`, and `disabled` drops everything, allowlisted users and groups included.

```jsonc
{
  "dmPolicy": "pairing",
  "allowFrom": ["412587349"]
}
```